Claude Haiku 5.5 has two price tiers on the Claude API's Message Batches API, chosen by prompt length. Prompts up to 100,000 tokens are billed at $0.05 / MTok for input and $0.25 / MTok for output. Prompts over 100,000 tokens are billed at $0.25 / MTok for input and $1.25 / MTok for output. Claude Haiku 4.5 is listed with a single batch price of $0.50 / MTok input and $2.50 / MTok output. MTok means million tokens.